An operations engineer named Ravi connected his agent to an outside search service. It worked through a week of testing, and then the agent crashed on the afternoon the service timed out. His Python tool had let the exception escape.

Real APIs time out, apply rate limits and return 500 errors, so a Claude Agent SDK tool that calls one has to plan for failure. The `@tool` handler should catch the problem and return a helpful error message in the result's `text` field instead of raising. The agent can work with a message such as "search failed, try again", but it crashes on an uncaught exception.

In the Agent SDK workshop's code, Ravi returns such a message through the `_text_result(...)` helper from inside an `except` block:

```python
except httpx.HTTPError as e:
    return _text_result(f"Search failed: {e}. Try a different query.")
```